`anthropic.compaction` is the span for a compaction in Claude API tracing, which has covered compactions in Claude Managed Agents sessions since December 16, 2026. The compaction's model and token usage are now recorded on the spans for its model requests. Update any query that reads those values from the `anthropic.compaction` span so that it reads the model request spans.